# A 413 that let a file through

A retailer's security engineer sees HTTP `413` entries in the logs and assumes the oversized uploads were blocked. Later those same files turn up in colleagues' Claude conversations.

The server behind those logs serves Inference hooks, a Claude Enterprise feature where Anthropic posts frames and expects an allow or deny verdict. Many servers ship with body limits far below what these frames need. Rejecting a file frame, sent by file checks (beta), counts as a webhook failure, and a `413` is a failure like any other. When failure handling is set to **Allow the request**, the file proceeds uninspected.

The effect can spread. Outside shadow mode, such failures count toward the circuit breaker, and a trip stops prompt checks as well.

The engineer should accept bodies up to 64 MiB, or have an Owner lower **Largest file size (MB)**. An actual denial is HTTP 200 with `{"action": "deny"}`.